After topping up a stalled job, a solar installer's quoting tool sends a follow-up nudge so that the agent will pick up where it left off. The developer wonders whether the nudge is needed at all.

It is not needed for work that the cap stopped. On Claude Managed Agents (beta), a session that reaches its budget, a hard ceiling on spend priced at public list rates, goes idle with the stop reason `budget_reached`. A session update continues it in one of two ways: set a new `max_list_cost` above the consumed list cost, or remove the budget. Removal is irreversible, since that session cannot receive another budget. As soon as the update is accepted, the budget-paused work resumes by itself and the client sends nothing more. One exception applies: a workflow run that an interrupt paused stays paused and needs a `user.message` asking the agent to continue its runs.